# How to Fetch a Project Document with curl (Claude Compliance API)

These steps retrieve one project document, text included, from the Claude API's Compliance API using curl in a shell.

**1. Put the compliance API key in an environment variable.** The command below reads it from `ANTHROPIC_COMPLIANCE_API_KEY`.

**2. Set the document ID.** The request path takes one parameter, `document_id`, a string holding the document's tagged (prefixed) ID. A project ID is not part of the path, so there is nothing else to fill in.

```bash
DOCUMENT_ID=claude_proj_doc_abc123
```

**3. Send the request.**

```bash
curl https://api.anthropic.com/v1/compliance/apps/projects/documents/$DOCUMENT_ID \
    -H 'anthropic-version: 2026-10-21' \
    -H "Authorization: Bearer $ANTHROPIC_COMPLIANCE_API_KEY"
```

## Notes on the headers

The endpoint `GET /v1/compliance/apps/projects/documents/{document_id}` lists two headers. One is `anthropic-version`, a string, which this command sets to `2026-10-21`. The other is `x-api-key`, also a string, which is optional and which this command leaves out.

Authentication in this command happens in the `Authorization` header. The compliance API key travels as a bearer token, which means that the header value is the word `Bearer`, a space, and then the key.

The quoting differs between the two `-H` arguments for a shell reason. The version header is a fixed string and sits in single quotes. The `Authorization` header needs double quotes so that the shell replaces `$ANTHROPIC_COMPLIANCE_API_KEY` with the key itself; inside single quotes, the literal variable name would be sent.